Jonas tests an agent inside a throwaway environment that he rebuilds after each run. He is tired of listing each tool the agent might need and wants it to proceed without prompts.

The Claude Agent SDK's `bypassPermissions` mode auto-approves tool uses without prompting. In Python he sets it in the options he passes to `query()`:

```python
from claude_agent_sdk import ClaudeAgentOptions

options = ClaudeAgentOptions(permission_mode="bypassPermissions")
```

The approval also covers calls to tools that he didn't list in `allowed_tools`, so that list doesn't limit what runs in this mode. The exception is the set of actions that no permission mode auto-approves.

Claude has full system access under `bypassPermissions`. Jonas should use it only in a controlled environment where he trusts all possible operations, and on Linux or macOS he should run it as a non-root user to avoid a startup failure.